**When a workspace starts requiring a user profile on inference requests**

Once a user profile is attached to a workspace, every inference request that the workspace serves has to name that profile. An administrator who wants to see when such an attachment happened can look in the activity feed of the Claude Compliance API, available at `GET /v1/compliance/activities`. The event is logged there under the type `platform_workspace_user_profile_attached`, which works as a value of the `activity_types[]` query parameter.